**Claude Code says my previous Remote Control session is unavailable. I assume my local work died with it, so do I have to start over?**

No. After `Previous session is unavailable — run /remote-control to start a new one`, your local Claude Code session keeps running. It just lacks Remote Control, the link that lets your phone or browser reach it. To restore remote access, enter this in the session:

```text
/remote-control
```

That starts a new Remote Control session under your current login. Be aware of one side effect: if you run `/remote-control` after this message without first restarting Claude Code, Claude Code leaves the conversation's earlier messages out of the new session.